`message_start` and `message_stop` bracket every complete Claude Messages API stream. Between them come potentially multiple content blocks and then one or more `message_delta` events. Each block consists of a `content_block_start` event, potentially multiple `content_block_delta` events and a `content_block_stop` event. `ping` events might be dispersed anywhere in the response. Anthropic advises using the client SDKs in streaming mode, and a direct API integration must handle these events itself.